**What is the Tally plugin I see in the Claude marketplace? I haven't come across it before.**

Tally is a plugin for building forms. It is listed in the Claude marketplace at claude.com/marketplace/plugins/tally, where its tagline reads "Create beautiful forms". The stated purpose is to create Tally forms faster with AI: a person describes the form they want, and the app generates the questions for it. The listing page carries an "Add to Claude" link and names the tools that the plugin provides, such as `create_new_form` and `publish_form`.